**Q: We run Claude Managed Agents on Amazon Bedrock. I was going to upload our skills with the Skills API, or else mount our GitHub repo. Which should I pick?**

Neither one is how it works on that platform. On Amazon Bedrock, where skills for Claude Managed Agents are in beta, agents get skills from folders. The Skills API is not involved, and neither is a GitHub repository.

The two options you mention are the general ways to deliver a skill, meaning a reusable, filesystem-based resource of workflows, context, and best practices: upload a custom skill and attach it to the agent, or load it from a repository mounted on the session. For your Bedrock agents, plan on folders instead.